**Q: I saw something called Maven Bio in the Claude marketplace. What is it for?**

Maven Bio is a plugin listed in the Claude marketplace, and its subject is biopharma. Its listing sums up the coverage in one line: "Biopharma catalysts, pipelines, trials, deals, and the citable primary sources behind them." The last phrase of that line concerns evidence. Besides information on catalysts, pipelines, trials and deals, the plugin is described as supplying the original documents that back the information up, so that they can be cited. One example in the listing is a claim about a drug approval that traces back to the FDA letter itself.